Billing under server-side fallback, a Claude API beta, is organized by attempt. An attempt is a run of the request on one model: first the requested model, then any fallback model that the API tries after a safety classifier refusal. How a request is charged is therefore defined for each of those runs, and the response reports that billing. Each attempt uses the request's `service_tier`, and prompt caches belong to one model, so a fallback model doesn't read what the first model cached.